**Python example for updating a Managed Agents model?**

*Need the call that switches an existing agent to Claude Opus 5.6. Python SDK.*

Retrieve the agent first, then call `client.beta.agents.update()` with its ID and version. Here `agent` is the retrieved Claude Managed Agents (beta) agent:

```python
updated_agent = client.beta.agents.update(
    agent.id,
    version=agent.version,
    model={
        "id": "claude-opus-5-6",
        "effort": "medium",
        "inference_geo": "us",
    },
)

print(updated_agent.model)
```

The `model` object carries the new ID plus two settings: an effort level of `"medium"` and an inference geo pin of `"us"`, which fixes where inference runs. Treat those two as examples and change or drop them to match your own choices. Printing `updated_agent.model` shows the model value that the agent has after the update.